# Acceptance checklist for a `disableDesktopLocalSessions` rollout

Use these checks after deploying the managed Claude Code setting `disableDesktopLocalSessions`, which removes on-device Code sessions from the Claude desktop app (v1.37937.0 or later). Test in the desktop app, because the terminal CLI ignores the key.

**Configuration**

- The value is the JSON Boolean `true`, as in this `managed-settings.json`:

```json
{
  "disableDesktopLocalSessions": true
}
```

- Where server-managed settings are in use, the key is present both there and on every computer. One place saying `true` can disable local sessions even if the other says `false`.
- Where they are not in use, the key is in the managed source that the desktop app reads, which is a single source by default.

**What the Code tab should show**

- The user's computer is gray and can't be selected in the environment selector, and its tooltip reads **Disabled by your organization**.
- On Windows, the WSL entry looks the same. Whether WSL sessions run on a managed device is governed separately.
- A new session defaults to the first SSH connection, provided one is configured.

**What should fail**

- Starting a session on the device.
- Resuming an existing local session, which remains in the list.
- Using an SSH connection that leads back to the same machine.

**What should keep working**

- SSH sessions to other hosts.
- Cloud sessions.

**Side effect to rule out**

If the deployment gave a device its first admin source, confirm that the policy Claude Desktop supplies, its egress allowlist for example, is still applied. Claude Code can stop applying it in this situation, and retaining it requires letting the embedding host add policy.